**Q: Our finance team has its own internal codes for tracking spend. I assumed Claude's usage reports can only be broken down by whatever categories Anthropic provides. Am I wrong?**

You are, if your organization is an eligible Claude Enterprise organization. Anthropic's Admin API for project tags, announced in beta on Dec 10, 2026, lets you set tags on claude.ai projects from your own systems. A project might be tagged with a cost code such as CC-4410 under a tag key called cost_code. Once projects carry those tags, your Claude Enterprise usage and cost reports group by them, which means the reports line up with the codes your finance team already tracks. The feature is in beta and is limited to eligible Claude Enterprise organizations.